**Q: Okay, so the Zoom plugin lets Claude make Zoom Docs, but what would I actually type? Is it only for meeting stuff?**

Meetings are one use, and your own notes are another. The "Create a Zoom Doc" example in the zoom-mcp skill of the partner-built Zoom plugin, in Anthropic's knowledge-work-plugins repository, offers three sample prompts:

- "Create a Zoom Doc with the action items from today's planning meeting."
- "Search for the product review and publish the recap as a Zoom Doc."
- "Turn these Markdown notes into a Zoom Doc."

For meeting content, the skill has you gather the material first with the Zoom MCP retrieval tools `search_meetings` and `get_meeting_assets`. In each case the document itself is created with `create_file_with_content` on the `zoom-docs-mcp` server.